Lena manages strategy staff at a consultancy on Claude Enterprise. Most of their days go to analysis, writing, and some coding, but a few people take on open-ended market investigations with no fixed path. She wonders whether everyone needs the strongest model.

Claude Opus covers the majority. It has High token intensity and suits complex reasoning, research, writing, analysis, coding, and multi-step tasks, which makes it a strong default for most roles.

Claude Fable fits the investigations. It is Anthropic's most advanced generally available model, best for the hardest, open-ended work: deep research, complex analysis, and long-running agentic work. Its token intensity is Very High, so it belongs on the hardest and highest-value work. Since model choice directly affects spend, Lena can ask her admin to make Opus the organization default and give Fable to the roles doing those investigations.